An invoice parser calls Claude Sonnet 5.6 through Vertex AI, uses the same JSON output schema on every request, and still fails when traffic rises. Exhausted schema compilation time is a candidate cause, because on Vertex AI and Amazon Bedrock an organization is more likely to use up its share even with one schema. The same holds for Claude Opus 5.6. On these two platforms the failure shows up as status 529, and the advice is to slow down the rate of sending.